**Q: Neither the complainant nor the respondent is in a union, but one witness we expect to interview is. I assume that alone is enough for the employment-legal plugin to raise a Weingarten flag?**

Yes, it is enough. The intake of the internal-investigation skill in Anthropic's claude-for-legal repository asks whether the respondent, the complainant or any anticipated witness is represented by a union or covered by a collective bargaining agreement. A yes for any of them flags the matter for Weingarten research. The skill's reason is that representational rights at investigatory interviews may apply and change the interview protocol. Once the flag fires, Claude is told to research the applicable rules, and the skill says not to interview until the protocol is adjusted.